`StopHookInput`, the TypeScript Agent SDK input for the `Stop` hook event, has a required boolean `stop_hook_active` and three optional fields: `last_assistant_message`, `background_tasks` and `session_crons`. Its counterpart for the `SubagentStop` event, `SubagentStopHookInput`, includes all four and adds the required strings `agent_id`, `agent_type` and `agent_transcript_path`.

```typescript
type StopHookInput = BaseHookInput & {
  hook_event_name: "Stop";
  stop_hook_active: boolean;
  last_assistant_message?: string;
  background_tasks?: BackgroundTaskSummary[];
  session_crons?: SessionCronSummary[];
};

type SubagentStopHookInput = BaseHookInput & {
  hook_event_name: "SubagentStop";
  stop_hook_active: boolean;
  agent_id: string;
  agent_transcript_path: string;
  agent_type: string;
  last_assistant_message?: string;
  background_tasks?: BackgroundTaskSummary[];
  session_crons?: SessionCronSummary[];
};
```